The prior-auth-review-skill in Anthropic's anthropics/healthcare repository marks MCP tool call transparency as required. Before every MCP or WebFetch call, Claude must display a concise notification naming the connector and the data being queried, such as "Verifying provider credentials via NPI MCP Connector..." After the results arrive, it must display a brief summary of findings. The rule applies to all data lookups: NPI, ICD-10, CMS Coverage and CPT/HCPCS validation.